**How to create and open files with Claude for iOS or Android**

File creation works on Claude Mobile, both Claude for iOS and Claude for Android. The feature's full name is code execution and file creation: Claude runs code in a sandboxed computing environment and produces Excel spreadsheets, PowerPoint presentations, Word documents and PDFs from a prompt in natural language.

1. **Check that the feature is on.** On the Free, Pro, Max and Ultra plans, open the side menu and tap the gear (or your initials or photo) to reach Settings. Select "Capabilities" and toggle Code execution and file creation on. On Team and Enterprise plans, an organization owner controls the feature in Organization settings > Capabilities.

2. **Describe the file you want.** For example:

```
Create a monthly budget tracker with income, expense categories, and
automatic calculations for savings.
```

Claude produces an Excel file with formulas and formatting.

3. **Tap "Download."** On Claude Mobile, this opens the file in one of two places: the system preview or a separate app. A .docx file, for instance, can open in the Word app.

4. **Return to the file later if needed.** There is no need to download a file the moment it appears. Files stay available for download throughout your conversation, so you can keep chatting with Claude and tap "Download" afterward.

The maximum size is 30MB per file for both uploads and downloads. Files sent to or saved from connected apps have different limits.